Task budgets, the advisor tool, and computer use each added support for Claude Opus 4.8 on May 28, 2026, the day that the model launched. High-resolution image input was supported on Claude Opus 4.8 as well, accepting images of up to 2,576 pixels on the long edge. That image limit was identical to the one on Claude Opus 4.7.